**Q: I opened Claude and just stared at the blank box. Meanwhile coworkers toss around "artifacts" and "connectors" as if everyone knows them. Where can I get the basics sorted out?**

Claude 101 is a good fit for those questions. It's a course on Claude Academy from the education team at Anthropic, the company that makes Claude. It takes up the situation you describe: you open Claude, see an empty box where you could type almost anything, and don't know what to say.

The course is also intended to help with the feature names newcomers keep hearing, namely connectors, artifacts, projects and skills, and with what each of them is and does. Along the way, Claude 101 teaches what Claude is and how to collaborate with it effectively on your own goals.